Porting an art-auction cataloging tool from the Claude API to AWS, a developer lists its moving parts: links to painting photos, provenance documents uploaded once and referenced later, a weekly bulk run, and a script that pulls spending figures.

None of these four carries over to Claude in Amazon Bedrock on the `bedrock-mantle` endpoint. URL sources for images and documents are not available, and neither is the Files API, so the photo links and the stored uploads both need rework. The bulk run used the Message Batches API and the script used the Usage and Cost API, and both endpoints are unavailable. The Models, Admin, and Compliance API endpoints are missing too.

The Messages API at `/anthropic/v1/messages` is supported, so the tool's requests go there.